A Claude response that runs into the `max_tokens` limit is clipped, and grading it as incorrect would pull down an eval's average because of an output cap. The report in the `/claude-api build-eval` workflow handles this by tallying such cases and leaving them out when it computes means. The runner flags them by setting `status` to `truncated` on the case's `results.jsonl` row; the field's other value is `ok`.